**Q: I launched `claude` once and quit, so my computer should recognize `claude-cli://` links now, right?**

Not yet. Starting an interactive Claude Code session and sending nothing does not register the handler, the piece that tells your operating system to open `claude-cli://` deep links in Claude Code. On macOS, Linux and Windows, registration happens when you do either of these:

- Send anything to an interactive `claude` session. A message counts, and so does `/help`.
- Start Claude Code in agent view, such as with `claude agents`, in a folder you have trusted.

A quick fix is to run `claude`, send `/help`, exit, and try the link again.